**Kinds of spend limit in Claude Tag**

Claude Tag offers three kinds of spend limit at `claude.ai/admin-settings/usage/claude-tag`. The organization-wide limit caps total Claude Tag spend across every Slack channel. The **Default spend limit** applies to each channel that doesn't have its own limit. A per-channel limit is set from the channel's row in the per-channel spend table and applies in addition to the organization limit. A channel doesn't need its own scope to take a per-channel limit.